**`argument-hint` in a Claude Code skill**

`argument-hint` is a frontmatter field in a skill's `SKILL.md` file, and its value shows after the command name in Claude Code. It can hold a placeholder such as `<branch>` that would otherwise sit in the description, where Claude Code displays angle brackets as `&lt;` and `&gt;`.

```yaml
---
description: Deploy a branch to staging
argument-hint: <branch>
---
```

If you also upload the skill to claude.ai or the Skills API, first check whether `argument-hint` is accepted there.